**Questions and answers on the components of Certificate Maker**

*What comes with the Certificate Maker plugin for Claude?*
Its marketplace listing shows two items under "What's included": Pagespool for CairoSVG and certificate-maker.

*Which address does the plugin's listing mention?*
The entry for Pagespool for CairoSVG says that it connects to api.pagespool.com.

*When is certificate-maker supposed to be used?*
According to its description, it applies when a person wants something to print in the form of a certificate, an award or a diploma. The examples given include awards for a sports team, for a school class and for a medal ceremony.

*Does it handle only lists of people?*
No. The description of certificate-maker allows for "a single one or one for each name on a list," so one recipient is covered as well as many.

*What does a person get after supplying a list of names?*
The plugin turns the list into certificates to print, with one finished page for every person named. The pages use one design throughout. They include the reason, the date and lines to sign on.

*Where is the plugin listed?*
Certificate Maker appears in the Claude marketplace at claude.com/marketplace/plugins/certificate-maker, where the listing has an "Add to Claude" link.